A role on a Claude project can be granted to four kinds of principal: one person, an RBAC (role-based access control) group, an entire organization, or everyone who holds a given organization-level role. The List project collaborators endpoint of the Claude Compliance API returns all four kinds in the same `data` array. Client code tells them apart by reading each entry's discriminator, which is `"user"`, `"group"`, `"organization"` or `"organization_role"` respectively. That discriminator field is named `type`.